Halfway through an algebra session, a tutoring app switches to a different Claude model because the student's questions have become harder. The app keeps its conversations on the server with message threads, a beta feature of the Claude Messages API (header `message-threads-2026-08-12`), and the request with the new model comes back as a 400 `thread_fingerprint_mismatch`.

That error means a fixed field changed, and it names the fields at fault. Fixed fields are those that must stay the same on every request of a thread; `model`, `thinking` and `tool_choice` are among them. An existing thread can't take a new value.

To switch models, the app starts a new thread. It sends the full conversation from its own copy, with `system`, `tools`, the new `model` and `"thread": {"type": "create"}`. Later turns then continue from the `id` of that new response.